Session `metadata` is the entire routing state of the bridge that connects Linear to Claude Managed Agents in anthropics/claude-quickstarts. At session creation, the bridge sets:

```
metadata: {linear_session_id, linear_org_id}
```

Later, Anthropic's idle webhook arrives with only a session ID. The bridge retrieves that session, reads the two keys back, and knows exactly where in Linear to reply. No routing information is stored in the bridge itself, and the quickstart's setup guide says this is what makes it stateless.